Lucía, a game developer, reaches her home folder through a link that resolves to `/data/you`. Claude Code's Bash sandboxing runs Claude's shell commands in a sandbox, and with a symlinked home directory those commands can't write to the `~/` paths she allowed. She has already added real paths for her deny entries, which have to be updated first. Builds still can't write to `~/work`.

What remains is to add the real path of each allowed `~/` path and keep the original next to it. In `allowWrite`, she lists both:

```
~/work
/data/you/work
```

Where the access comes from an `Edit` rule, the real path starts with `//`:

```
Edit(~/work/**)
Edit(//data/you/work/**)
```

Any `allowRead` entries inside those paths need the same treatment. When an administrator manages the sandbox settings, these edits are that administrator's job.